**`Fetching the marketplace from GitHub failed on both attempts` in Claude Code**

Claude Code prints `Fetching the marketplace from GitHub failed on both attempts` when adding or updating a plugin marketplace (a catalog that plugins are installed from) doesn't succeed. The full output contains two errors, one labeled `SSH` and one labeled `HTTPS`. Which one to work on depends on your GitHub account. If you've added an SSH key to it, fix the SSH error. If you haven't, fix the HTTPS error.